Printing an exact HTTP request would normally include the credential, since the `ant` CLI authenticates to the Claude API by placing the API key in a request header. The tool's debug output leaves the key out. After running the command below, which lists agents (a beta resource), the key is absent from the trace on stderr.

```bash
ant --debug beta:agents list
```

In its place, the credential line produced by `--debug` reads `Authorization: Bearer <REDACTED>`.